**Leaving the permission policy blank on a Bedrock toolset**

If you create an agent and put no permission policy in a toolset's `default_config`, Claude Managed Agents on Amazon Bedrock (beta) assigns one. For the built-in agent toolset and for MCP toolsets, the usual result is mixed behavior: a given call may go ahead unapproved, may pause for your approval, or may be denied. That policy is named `auto`. Where it isn't available, the behavior is uniform and each call pauses for approval, which is the `always_ask` policy.